**A city name cut off mid-word in a streamed tool call**

Seeing `{"location": "San Fra` in a Claude Messages API stream does not indicate a corrupted tool call. The unclosed quote and missing brace are normal, because streamed input for a `tool_use` block is sent as partial JSON strings and not as one complete object. Code that reads a single event therefore holds only a fragment. The fragment lives in the `partial_json` field of a `content_block_delta` event whose delta type is `input_json_delta`.